**Finding the JSON in a Claude response (Python)**

After a Python call that asks Claude for structured outputs, meaning a reply that follows a JSON schema, the data still has to be located and parsed. Assume `response` came from `client.messages.create()` with `output_config={"format": {"type": "json_schema", "schema": {...}}}`. These two lines extract the string and convert it:

```python
text = next(block.text for block in response.content if block.type == "text")
data = json.loads(text)
```

The filter on `block.type` is there because the place that carries the schema-conforming JSON is the text content block.